**Optional headers when fetching batch results**

A request for Message Batch results in the Claude API may include two optional headers, each with a string value. The call below sends one of them, set to `2026-10-21`, and leaves the other out:

```bash
curl https://api.anthropic.com/v1/messages/batches/$MESSAGE_BATCH_ID/results \
    -H 'anthropic-version: 2026-10-21' \
    -H "Authorization: Bearer $ANTHROPIC_API_KEY"
```

The header shown there is `anthropic-version`. The second optional header that the Retrieve Message Batch results endpoint accepts is `anthropic-workspace-id`.